**We care about spend. Which Claude model and request settings make a sensible starting point for moderating comments in batches?**

A Haiku model is the starting point when you want lower costs, specifically `claude-haiku-4-5-20251001`. With the Python SDK, the request looks like this:

```python
response = client.messages.create(
    model="claude-haiku-4-5-20251001",
    max_tokens=2048,
    messages=[{"role": "user", "content": assessment_prompt}],
)
```

The variable `assessment_prompt` is a single string containing the comments to evaluate, the unsafe content categories and the instructions for the JSON reply, sent as one user message. The `max_tokens` value of 2048 is a raised token limit that gives room for a batch's longer response. Batching is itself a cost measure, intended for cases where real-time moderation isn't necessary.